Start a shell, run commands in it, and replace it on request: a Python application serving the Claude API bash tool needs those three operations.

```python
bash_session = BashSession()
print(bash_session.execute_command("cd /tmp && pwd"))
bash_session.restart()
```

The first line launches a single long-lived bash process with `subprocess.Popen`, piping `stdin` and `stdout` and setting `text=True`. The second gets the command's output back as one joined string. The third kills the process, waits for it and runs `__init__` again. Anthropic's example class with these methods is `BashSession`. It omits the timeout that a complete implementation requires for hung commands.